Promoting Claude Code on a team can grow into a second job if every win needs a polished document and every repeated question gets a fresh reply. The lighter approach is to grab a screenshot as the win happens and add a sentence or two, to respond to a question one time in public and point later askers to that response, and to start the weekly show-and-tell thread while leaving teammates to fill it. These are the habits the Claude Code champion kit recommends so that the champion role stays manageable.